Timing is the developer's decision in one Claude API way of summarizing a conversation: you pick the moment, and the summarizing request is able to run in the background. The newest turns can follow the summary unchanged. If the model is one with preserved thinking, thinking inside those retained turns can remain valid. These options came to the Messages API on September 14, 2026 as on-demand compaction, a beta enabled by the `compact-2026-09-04` header.